**Q: The deploy succeeded, the notification never fired, and our end-to-end tests all passed. How is that possible?**

Check where those tests entered the system. The On-Call Kit's deploy-rollout triage reference (a fictional worked example in anthropics/oncall-kit) describes this pattern: a deploy "succeeded" but the downstream notification never fired, and every prior "end-to-end" test injected its payload downstream of the sender. In that case the usual meaning is that the sender has never actually been tested. The reference says to treat the pipeline as unverified from the front door and to test from the true entry point before trusting any component. In its fictional incident INC-142, this gap cost 3 false "verified" claims.